The proposal-builder skill in Anthropic's Small Business plugin, published in the GitHub repository anthropics/knowledge-work-plugins, has an output template for the review message that Claude shows the business owner before a proposal goes out. Its premise is that the owner checks two things before sending: the price and the scope. The template tells Claude to structure the review around those two things and "then get out of the way."